A code reviewer at a logistics company is reading a pull request that adds Zoom calls to the dispatchers' Electron app. She wants a reference order of operations to check the startup and shutdown code against.

The partner-built Zoom plugin for Claude, found in anthropics/knowledge-work-plugins, supplies one in the sequence diagram of its Electron Meeting SDK "Lifecycle Workflow" page. Starting from the Electron app, the order is:

1. `initSDK`
2. `authWithJwt`
3. create/get meeting service
4. `joinMeeting`/`startMeeting`
5. subscribe callbacks
6. apply controller actions
7. `leaveMeeting`
8. cleanup

She can confirm that controller actions come after `authWithJwt` and the join or start, since the plugin notes that controller operations before successful auth or join usually fail or no-op. She should also find cleanup after `leaveMeeting`, which the plugin says prevents stale state and callback leaks on app relaunch.